**Q: I study AI alignment and have almost no budget for model calls. Does Anthropic do anything for researchers like me?**

Yes, Anthropic runs the External Researcher Access Program. It gives free API credits to researchers whose work covers AI safety and alignment topics that Anthropic considers high priority, and its purpose is to lower the barrier to entry for that research. The credits are for Anthropic's standard model suite, so they pay for API calls to the regular Claude models and do not unlock non-standard or nonpublic ones. Working in alignment means you might qualify, but approval isn't guaranteed: you submit an application, Anthropic reviews it, and Anthropic can reject a submission for any reason.